**Who is told when credit runs low**

Organization owners in Claude for Government learn by email when the funding pool their organization is linked to, its billing account, is getting short of credit. An organization without any owners is still covered, because in that case the message goes to tenant administrators. These emails are the alerts triggered when the billing account's balance runs low.